**Q: About to write a fresh runner so I can hill-climb our Claude app's eval. Anything to do before I start coding?**

Search your codebase first. Hill-climbing (iteratively changing the app and rerunning a fixed eval) needs a runner that persists the full transcript, `model`, `usage` and grade dict for every case. An existing runner or wrapper for this eval may already save those fields, and you should look for one before building anything new.

Then run the eval once. That run confirms it works and shows you the shape of its output. If a recent results file is handy, you can work from that file instead of doing a new run.